**Why doesn't the `span_id` on my tool events point at the tool span?**

*Q: I assumed `tool_decision` and `tool_result` events in Claude Code would both carry the ID of `claude_code.tool`. Mine don't. Is that a bug?*

It's expected. With Claude Code tracing (beta) on, an event takes the `trace_id` and `span_id` of whichever span is active when it is emitted. A `tool_decision` event carries the IDs of the call's `claude_code.tool.blocked_on_user` span, which covers the permission wait, when the call is decided by a permission rule, the permission mode, an answer to a terminal permission prompt, or an Agent SDK `canUseTool` callback. A `tool_result` event in the main session, outside subagents and Code Mode, carries the IDs of `claude_code.interaction`, the span for the whole turn. To reach the `claude_code.tool` span, join on `tool_use_id`.